**Learning Claude Code by watching it move**

Aisha is in her second week of a coding bootcamp. Her mentor has installed Claude Code for her, but long pages of reference text do not stick. She learns better by seeing something happen and then trying it, and she has been hunting for video tutorials in a browser tab.

Claude Code has its own teaching command for people in her position. Running `/powerup` in the terminal gives interactive lessons with animated demos. Aisha starts Claude Code:

```bash
claude
```

Then she enters the command:

```text
/powerup
```

When a question remains after a lesson, she can also put it to Claude directly, for example "what skills are available?", because Claude can answer questions about its own features and limitations.